A shell command that may read outside a session's folders used to bring a question from Claude Code. With Claude Desktop v19.39161.1, released 2026-12-17 and also covering 19.39161.0, that question went away in Auto mode on Anthropic's API, and the decision passed to the safety check of Auto mode. The managed setting affected by this change was `blockReadsOutsideWorkingDirectories`.